**Finding out how long a Claude API feature keeps data**

What a Claude API feature stores is described on that feature's own documentation page, along with the duration if a specific one has been set. Behind those per-feature details is a general commitment: Anthropic deletes retained data as soon as is practical and aims to let customers control the length of retention. The deletion window is called the time to live, or TTL.